**Keeping every developer on the same Claude Code channel**

An enterprise may want all of its developers to follow one Claude Code update track, for example stable, rather than having each person choose latest or stable individually. Claude Code supports this for enterprise deployments through managed settings, which can enforce a consistent release channel across the organization. The channel setting is named `autoUpdatesChannel`. Note that it doesn't select the channel for installs from Homebrew or from the apt, dnf and apk repositories.